**Pocket texts and hellos**

Omar tests software for a delivery company's texting assistant. His checklist includes the messages that real people send by accident or out of politeness: a casual hello, or a string of letters typed in a pocket. He wants to know whether these slip past the send function.

With the Claude API setting `tool_choice={"type": "any"}`, which requires a call to one of the provided tools, Claude Haiku 5.5 (`claude-haiku-5-5`) still uses a tool for such input. In the Claude Cookbook notebook "Tool choice" (published May 15, 2024), "Hey there! How are you?" was answered through `send_text_to_user`, the tool that sends a text message. The nonsense message "askdj aksjdh asjkdbhas kjdhas 1+1 ajsdh" went through the same tool, with a text saying that the message was unclear and asking what the user needed help with.

Omar's tests cannot use this setting on Claude Opus 5.5, Claude Sonnet 5.5, or Claude Fable 5.1, which return a 400.